The download link for a Claude organization data export expires 24 hours after it is created, and it may work only once. A Team or Enterprise Primary Owner should download the file right away when the email arrives. If the link has expired or won't open, repeating the export process from Organization settings > Data and privacy produces a new one.